One step in setting up the Managed Agents poller demos of anthropics/claude-quickstarts cannot be done by Claude on the user's behalf: creating the key for the self-hosted environment. The user mints it in the Console under Environments, picking the environment that `ant apply` just created and opening Keys. They then run `cp .env.example .env` and paste the value into `.env`, bearing in mind that the example line there is commented out. Under the runbook, Claude must not echo it or write it to a log. The line to add is `ANTHROPIC_ENVIRONMENT_KEY=...`.